**At-least-once delivery in the Compliance API Activity Feed**

Delivery guarantees describe how many times a consumer can expect to see each record. The Activity Feed of the Claude Compliance API, served at `/v1/compliance/activities`, should be treated as *at-least-once*. A traversal that paginates correctly returns every activity, so nothing is skipped, but an activity can arrive more than once. The repeat happens when a request is retried after a partial failure and re-delivers activities that the client already stored. The remedy is to deduplicate on the activity `id` field.

Proving that a traversal was complete is the client's job. The list endpoints return neither a `total_count` field nor a checksum, so there is no server-supplied number or hash to compare with what was stored. The integration keeps its own evidence instead.

Counting activities and judging whether the number looks plausible is a tempting substitute, and it does not work. Activity volume is not a completeness check. The `claude_*_viewed` activity types show why: they follow each app's loading pattern. A stretch of time can contain chat messages and no `claude_chat_viewed` activities, and that alone does not mean data went missing.

Two mechanisms carry the completeness argument. The first is the traversal itself, continued until `has_more` is `false`. The second is the overlap or reconciliation pass used with window polling, the consumption pattern in which a scheduled job reads time windows bounded by `created_at.gte` and `created_at.lt`. Overlapping or replayed windows return some activities again, and the same `id`-based deduplication removes those repeats.